A logistics company is building an internal freight-quoting assistant on Claude Platform on AWS. Its cloud engineer has been approved for the extra safeguards program and is drafting a ticket list: does she need to provision storage, an encryption key, or both?

The program is Enterprise Frontier Safeguards (EFS), which is in beta, and on Claude Platform on AWS only the bucket is mandatory. Bringing your own encryption key is optional, and a workspace that has no customer-managed key uses an Anthropic-managed key. She can therefore list the bucket as required work and the key as a separate decision.

Both resources are added in the same place. In the Claude Console, which she opens from the AWS Console, she goes to the Data retention page and selects **Organization** at the top. From that view she adds the bucket and, if her team wants one, the key.